An engineer on a photo-cataloging service is ready to connect a Google Cloud project to his Anthropic organization. His notes list two identifiers for the project, an ID and a number, and he has to choose one.

In Anthropic's Verification Portal, he opens the linked accounts page at portal.anthropic.com/linked-accounts, clicks Link account, selects his cloud, enters the identifier and clicks Next. Each cloud wants something specific:

- **AWS:** the 12-digit account ID, followed by an answer to "Which kind of AWS account is this?"
- **Google Cloud:** the project ID, not the project number.
- **Microsoft Azure:** both the subscription ID and the directory (tenant) ID.

He types the project ID, and the portal shows the setup for that project. After linking, the portal lists the project by its project number, which can surprise someone searching for the ID they entered.